**Can several customers share one workspace if one of them brings a bucket?**

My assumption was that I could leave all my customers' Claude Platform traffic in one shared workspace and attach one customer's bucket for Enterprise Frontier Safeguards (EFS). I also figured my staff would keep handling reviews for them. Correct?

**Answer:** Neither assumption matches how a customer-held bucket works in EFS. That customer's traffic goes through a workspace you link to them alone, not one shared with others. Their bucket is attached to that linked workspace, along with their key if they have chosen to hold one. Review moves to their side as well: the customer's own team reviews their EFS Safety Cases.